**Unsupported-model errors for per-message effort**

Per-message effort (beta) returns a 400 error when a `system` message sets `output_config.effort` for a model that lacks the feature, and the wording depends on the platform.

- Usual text, for models such as Claude Fable 5: `output_config.effort requires a model that supports per-turn effort; this model does not`
- Text on Amazon Bedrock, for those same models and also for Claude Opus 5: `Extra inputs are not permitted`

Claude Opus 5 supports the feature on the Claude API, so its failure is specific to Amazon Bedrock.